# How to Keep Client Records Current with Intuit Accountant Suite

These steps are for accounting and bookkeeping firms that use the Intuit Accountant Suite connector to maintain QuickBooks client books from Claude.

1. **Maintain the lists.** Use the connector to keep each client's chart of accounts, which is the list of accounts in the books, clean and current, together with its products, customers and vendors. The account tools are `accounts_search`, `accounts_get`, `accounts_create`, `accounts_update` and `accounts_balances`.

2. **Bring in bank activity.** Connect the client's bank and card accounts, then categorize and match transactions as they arrive.

3. **Record entries.** Ask Claude to enter bills, expenses and payments, as well as deposits and transfers. Adjusting journal entries can be recorded through the connector too.

4. **Handle invoices and estimates.** Either document can be created, updated, sent or duplicated. For billing that repeats, set up a recurring invoice.

5. **Work with attachments.** The connector has five attachment tools: `attachments_begin_upload`, `attachments_upload`, `attachments_link`, `attachments_search` and `attachments_delete`.

6. **Reconcile and close.** Reconcile every account to its statement, and then close the books.

The numbering is one workable order for these tasks and is not a sequence that the connector's listing requires. The listing gives the tool names above without describing their inputs.